A wedding photographer has a crowded inbox and needs to find a long exchange with a venue, read it through, prepare an answer and tidy up afterward. She asks which mail actions Claude has available for her Fastmail account. The Fastmail MCP server, listed in the Claude marketplace, names its tools. MCP is the open standard that AI clients use to talk to external data and tools. The email-related tools include these seven:

```
search_email
read_email
read_thread
draft_email
archive_email
delete_email
list_folders
```

Going by the names, they cover finding messages, reading one message or a thread, drafting, archiving, deleting and listing folders. Fastmail says Claude performs requests against the user's real Fastmail account, so archiving and deleting affect her actual mail.